**Chart reading and UI replication after a model upgrade**

An app that reads charts or reproduces an interface in frontend code may have accumulated prompt adjustments to compensate for an older model's vision. After switching to Claude Opus 5, test those adjustments again, because they may have become unnecessary. The reason is that Claude Opus 5 is strong at interpreting diagrams, documents, and charts, and at replicating the look of UI and frontend designs.